# How to trace a reconciliation break with break-trace

These steps describe the procedure that the break-trace skill gives Claude. The skill is part of the GL Reconciler plugin in Anthropic's anthropics/financial-services repository. A break is a disagreement between the general ledger (GL) and a subledger.

**Before starting.** Run break-trace only once gl-recon has classified the break. The starting material is one break row, made up of its key, GL values, subledger values, bucket and likely cause.

**Step 1: pull the GL side.** Through the internal-gl MCP (a Model Context Protocol connector), fetch the journal entry or posting that produced the GL line. Five details are wanted from it:

- entry id
- posting date
- source system
- batch id
- preparer

**Step 2: pull the subledger side.** Through the subledger MCP, fetch the transaction that matches. Collect these details:

- trade id
- trade date and settle date
- counterparty
- source feed
- the FX rate used

**Step 3: diff the attributes.** Set the two records side by side and line up five things: posting date, FX rate and date, account mapping, quantity sign and amount sign. The attribute that differs is usually the cause of the break. The skill's wording is "usually", so a difference found here is the probable explanation and not a certain one.

Those three steps, GL side, subledger side and diff, make up the whole trace path. Once they are complete, Claude writes the root cause of the break and returns it in a structured result.